# How to give your Claude Agent SDK agent a new job (Python)

The starter agent from the Claude Agent SDK quickstart reviews a file called `utils.py` and fixes bugs that would cause crashes. You can reuse it for other work by editing two inputs to `query`, the function that starts the agentic loop: the `prompt`, which says what to do, and the options, which configure the agent.

**1. Change only the prompt.** Many tasks need no new configuration. Replace the bug-fixing request with one of these and run the script again:

- `"Add docstrings to all functions in utils.py"`
- `"Add type hints to all functions in utils.py"`
- `"Create a README.md documenting the functions in utils.py"`

**2. Change the options when the behavior must change.** In Python the settings live in a single `ClaudeAgentOptions(...)` object. The pre-approved tools, the permission mode and the system prompt are all fields of it, so customizing the agent means setting another field there. TypeScript uses the `options` object passed to `query` for the same purpose.

**3. Add web search.** Put `WebSearch` in the list of allowed tools:

```python
import asyncio
from claude_agent_sdk import query, ClaudeAgentOptions, ResultMessage

options = ClaudeAgentOptions(
    allowed_tools=["Read", "Glob", "WebSearch"], permission_mode="acceptEdits"
)


async def main():
    async for message in query(
        prompt="Create a README.md documenting the functions in utils.py",
        options=options,
    ):
        if isinstance(message, ResultMessage):
            print(f"Done: {message.subtype}")


asyncio.run(main())
```

Here `permission_mode="acceptEdits"` auto-approves file edits.

**4. Study larger agents.** Complete examples, among them an email assistant and a research agent, are published at https://github.com/anthropics/claude-agent-sdk-demos.